**Q: `anthropic` 1.x depends on `httpx2` already, so I figured I never have to list it myself. Correct?**

Only if your own code never imports it. Once a file in your project imports `httpx2`, declare the dependency in your manifest:

```text
httpx2>=2.0
```

A project without such an import doesn't need that line.

The upgrade to the `anthropic` Python SDK 1.x brings a second HTTP-related change while you're in that file: `httpx-aiohttp` is dropped. Delete it from the declared dependencies, and if it is installed, remove it from the environment as well:

```bash
pip uninstall httpx-aiohttp
```